# Decision guide: what to do after a turn ends without a normal answer

This guide applies to the Python Agent SDK (`claude-agent-sdk`). Each branch starts from the fields of `ResultMessage`, the final message of a turn.

**`subtype="success"`, `is_error=True`, `stop_reason="refusal"`.** The model declined. Show the refusal text from `result`. When that field is empty, take the text from the `AssistantMessage` that came before it.

**`subtype="success"`, `is_error=True`, `stop_reason="tool_deferred_unavailable"`.** You resumed a session holding a deferred tool call, meaning one left pending, and the tool could not be found. A disconnected MCP server is one cause. By default the call stays pending, which leaves two choices:

- If you need the tool, make it available and resume again with no prompt. The pending call then runs first.
- If you can do without the tool, drop the call.

Sending a prompt does not clear the pending call by default, because the prompt never reaches Claude. This holds equally for a prompt passed with the resume and one sent after it.

**`terminal_reason` is `"aborted_streaming"` or `"aborted_tools"`.** The turn stopped before completing. Check your own code first, since `interrupt()` and a permission callback that returns `PermissionResultDeny` with `interrupt=True` are the common triggers. Other values include `"completed"`, `"max_turns"` and `"api_error"`.

**`terminal_reason` is `None`.** This alone doesn't signal success or failure. It occurs on CLI versions older than the field, on local commands such as `/voice` or `/usage` that bypass the query loop, and on synthesized error results when the session fails fatally.

**You can't tell whose turn it was.** In streaming input mode on SDK 0.2.137 or later, read `origin`. `None` or `{"kind": "human"}` marks your prompt, and `origin["kind"]` of `"task-notification"` marks a background-task notification. Don't discard the latter on `kind` alone, because it may contain Claude's reply to a message you sent while the turn ran tools.